**A login carries your role into Terraform**

A login gives the Anthropic Terraform provider exactly the role you hold. For Claude Managed Agents on the Claude API, creating, changing or destroying agents, deployments, vaults, vault credentials or environments takes a developer role or higher. You can hold that role in the organization or in the workspace where the login acts, and in that workspace, Workspace Limited Developer is sufficient. Lower roles, including user and billing, allow reading these resources, while the API rejects the changes.